An agent that fills in shipping forms worries Lena, a logistics developer. A single reply might ask to click a field, type an address and look up a rate with her own tool. If the click fails, she does not want the address typed into whatever window has focus.

The beta tool runner in the Anthropic TypeScript SDK (`client.beta.messages.toolRunner()`) handles this for the computer toolset, `computer_toolset_20260801`, the family of desktop tools such as `left_click` and `type`. It executes a turn's computer actions in order and halts at the first one that fails or is refused. A failed click, or one that her `confirm` approval callback declines, therefore means that the typing after it does not happen.

The halt applies only to computer actions. Other tools in the same turn still run, so her rate lookup executes anyway.